A `Verified` line is printed for each artifact that passes the cosign signature and provenance checks on a Claude Enterprise MCP tunnel release. The artifacts are the Helm chart, `tunnel-gateway` and `tunnel-client`, so a full pass gives three lines. With three, deploy by the digests that you checked, and copy the release to your private registry if you want to use one. With fewer, don't deploy the release.